**Six rounds into tuning our Claude agent, nobody remembers what `v1` versus `v4` changed. Can the hill-climb report label each variant?**

Give each variant directory a `summary.json`, which the `/claude-api hillclimb` report uses as that variant's header:

```json
{ "description": "Enable web_search tool",
  "target": "tools",
  "suspicious": "val lift not replicated on a second seed" }
```

`description` says what the change was. `target` names what it touched and takes one of `system_prompt`, `skill`, `tools` or `code`. `suspicious` flags a result you doubt. All three are optional, so include only what applies. Despite the file's name, aggregate stats don't belong in it, because the report recomputes those from `results.jsonl`.